**I'd like two Anthropic organization webhook endpoints, one for key events and one for storage events, both hitting the same URL. Allowed?**

Not while both are enabled. In organization webhooks (beta, Claude API), two enabled endpoints in the same organization can't share a `url`. Either give each its own URL, or list all the event types in a single endpoint's `enabled_events`:

```json
{
  "url": "https://example.com/anthropic-webhooks",
  "enabled_events": ["external_key.failed", "external_storage.failed"]
}
```

Whichever you choose, the `url` must use HTTPS on port 443 and a public domain name. An IP address isn't accepted in place of the domain. Endpoints are managed in the Admin API under `/v1/organizations/webhooks`.